`EagerInputStreaming` is a field that a tool of the beta streaming tool runner in the Claude API Go SDK receives through an additional entry in the request. Alongside the tool in the runner's `[]anthropic.BetaTool` slice, the developer puts a `BetaToolParam` into `params.Tools`, where `params` is the `BetaMessageNewParams` given to the runner. That entry sets the field and repeats the values of the tool's `Name()`, `Description()` and `InputSchema()`. The runner performs no schema validation, so the tool's handler must check the input.